**anthropics/claude-code-action for untrusted input**

`anthropics/claude-code-action` is the action to use, in place of the Claude Code Base Action, when a GitHub Actions workflow processes untrusted input such as issues, fork pull requests or external comments. It provides actor permission checks. In pull request contexts it also restores project configuration from the base ref. The README of the Claude Code Base Action calls it "the supported path for those scenarios."